A person on a Free, Pro, Max, or Ultra plan can't get Claude working in Slack channels through that plan, because these are individual plans. An organization that uses Claude through a third-party deployment is excluded as well. Tagging `@Claude` in Slack takes a Team or Enterprise plan on Anthropic's first-party service, the only setups where Claude Tag is offered.